Taking a Claude Tag bundle away from a Slack channel or workspace requires the `id` that came back when the bundle was attached, so that value is worth saving. It goes at the end of `DELETE /bundles/{bundle_id}/targets/{id}`. Seeing every channel and workspace that currently has the bundle takes `GET /bundles/{bundle_id}/targets`, and adding another takes `POST` to that path. Together these are the `targets` endpoints of the Claude Tag API, a beta for Claude Enterprise organizations.